`depends_on` links the resources of the Enterprise Frontier Safeguards (EFS) Terraform file for a customer-held S3 bucket into one sequence:

1. Ownership controls: `BucketOwnerEnforced`.
2. Public access block: all four settings `true`.
3. Versioning: `Enabled`.
4. Default encryption: `aws:kms` with the file's own key and `bucket_key_enabled = true`.
5. Lifecycle rules.
6. Four inventories.
7. The bucket policy.
8. The five retained-data roles.

Steps 1 to 7 are marked `prevent_destroy = true`. That protection lasts only while a resource's block remains in the file; delete the block and the next apply destroys what it described.